**Where it applies** is the section of a Claude Tag bundle's page that turns the bundle, and the Amplitude connector inside it, on in chosen places. Click **Add place**, choose a workspace or channel under **Where**, and click **Add**. The bundle then applies in that place and in every channel beneath it. Click **Save changes** to save the places. Until places are added, a new bundle applies nowhere.